# Troubleshooting: a Claude Desktop session doesn't request the provider's Auto mode review

**Symptom.** After an Auto mode test on an LLM gateway deployment, the Claude Desktop diagnostic report shows a `cli_api_auto_mode_server_check` line with `not_requested`. Read its `reason` and `switch` values.

**`beta_rejected`.** An earlier request asking for the review came back with `400`, `403`, `422`, `500`, or `502`, from either the gateway or the provider behind it, and the session stopped asking. The gateway's logs tell you which one refused. For a gateway refusal, make it accept the `safeguards` field along with both `dangerous-tool-use-2026-09-03` and `dangerous-tool-use-2026-10-15`. For a provider refusal, treat it as `server_unsupported`: switch to a provider and model that run the review, or, before Claude Code's built-in safety check ends on February 16, 2027, turn off **Server-side Auto mode checks** for now.

**`betas_disabled` with `switch` `off`.** **Server-side Auto mode checks** (`inferenceGatewayAutoModeServerChecks`) is off on this device. You turned it off, Claude Desktop can't read the key's value, or the key is unset on an earlier version that defaults to off. Enable it for the device. On an earlier version, updating Claude Desktop is an alternative.

**`betas_disabled` with `switch` `on`.** Experimental betas are turned off by a compliance policy or by the device's own Claude Code managed settings, and that takes priority. A later `requested` line means you can ignore this one. Without such a line, look for `CLAUDE_CODE_DISABLE_EXPERIMENTAL_BETAS` in the device's Claude Code managed settings.

**`third_party_switch_off` or `user_switch_off`.** The `CLAUDE_CODE_AUTO_MODE_SERVER` variable is disabling the provider's review. Remove it from the test device.